**Why an eval score moves when the model has not changed**

The audit checklist in the eval-audit-and-sweep skill, from Anthropic's "Picking the Right Model" workshop, describes several ways a score can shift for reasons outside the model. They differ in what the score ends up depending on.

| Cause | What goes wrong | What the checklist asks for |
|---|---|---|
| Leftover files, database rows, git history, environment variables or cached results | Results depend on execution order, side effects leak between tasks, and agents can read hints from earlier runs | A fresh, isolated environment for each trial |
| Unseeded randomness or simulators, order-sensitive iteration over unordered sets or dicts, hash-randomised keys, timestamp-dependent paths, unordered directory listings | Scores vary from run to run | A pinned seed, and sorting of anything whose order reaches the model or grader |
| Rate-limit and overloaded responses that are not retried | Spurious failures can make one model, or one time of day, look systematically worse | Retries, with a per-trial retry count so latency metrics can exclude them |
| Unpinned dependencies | This month's score and next month's are not comparable, even on one model | Pinned versions, a versioned task set, and a containerised or otherwise specified environment |

The LLM's own sampling is handled differently. For parameters such as temperature, the checklist calls it good practice to use the value intended for production.

Whatever variation remains has to be measured. The harness should be able to run the same task set several times, with three or more being common, and report the spread, since smaller differences than that spread carry no meaning. As a rough heuristic, a gap in pass rate is worth acting on once it reaches several multiples of the run-to-run standard deviation. A noise floor above the difference the user cares about should be raised before any sweep across models begins.